**What a `Bash` completion notification establishes**

A completion notification from a background `Bash` call establishes one thing in `/claude-api hillclimb`: the eval runner has exited. It says nothing about whether every case of the Claude-powered app's eval was recorded. Confirmation comes from the round's `vN/` directory on disk. There, `vN/results.jsonl` should contain N×R rows, meaning N cases times R repetitions, and `vN/summary.json` should exist. A short row count calls for launching the same command again, which resumes where the run stopped.